**Q: Our admin put a `UserPromptSubmit` hook in managed settings to scan what Code Mode returns. After we upgraded Claude Code, it stopped seeing any output. Don't managed hooks get everything?**

No. From Claude Code v2.1.328 on, `UserPromptSubmit` hooks don't receive the output of Code Mode code, and setting the hook in managed settings makes no exception.

Code Mode is the experimental feature in which Claude writes JavaScript that makes several tool calls in one step. The place to inspect that code's output is a `PostToolUse` hook that matches `REPL`, the tool that runs the code. Move your check there and read the output from `tool_response`, which has fields such as `code`, `result`, `stdout`, `stderr`, and `toolsUsed`. The same hook also runs when background code finishes and when code throws an error.